**To wipe all metadata from my Managed Agents session on Amazon Bedrock, I just send `"metadata": null`, yes?**

That won't clear it. On the beta Update Session endpoint (`POST /anthropic/v1/sessions/{session_id}`), a null for the entire `metadata` field leads to one of two outcomes: the service ignores the null, or it fails the request with a 400 error and saves nothing. Either way, the existing metadata survives. Deletion works key by key, so to empty the metadata, name every key and set each one to null. For a session whose metadata holds the keys `foo` and `team`, send:

```json
{
  "metadata": {
    "foo": null,
    "team": null
  }
}
```